The fixed group of fields in a Claude API message thread (beta) goes on every request, with the values used on the create request. Its members are:

- `model`
- `tool_choice`
- `thinking`
- `mcp_servers`, apart from each server's authorization token
- `context_management`
- `output_config`
- the `skills` in `container`
- the top-level `cache_control`
- the set of betas in the `anthropic-beta` header

Sending a different value produces a 400 error with the code `thread_fingerprint_mismatch`. The error message names the fields that differ.